# Troubleshooting: Is Prompt Caching Working in My Claude API Requests?

**Situation.** A service calls the Claude Messages API over raw HTTP with `claude-opus-5-6`. Its requests include `cache_control`, the marker that enables prompt caching, and the developer cannot tell whether cache hits are occurring.

**Read the usage fields first.** The response's `usage` object is the place to verify hits, through `usage.cache_creation_input_tokens` and `usage.cache_read_input_tokens`. With the response body stored in a shell variable called `response`, `jq` prints both:

```bash
echo "$response" | jq -r '.usage.cache_creation_input_tokens'
echo "$response" | jq -r '.usage.cache_read_input_tokens'
```

**Check which block carries the marker.** The stable prefix is the front part of the prompt that is identical between requests, and `cache_control` should be on the block that ends it. A marker on a block whose text changes with every call lies outside that prefix, so move it back to the last unchanging block.

**Check whether placement is automatic.** Look at the nesting level of the key. When `"cache_control"` appears at the top level of the request body, the API picks the position itself and uses the last cacheable block. Compare that block with the end of the stable prefix, and mark a block directly if they differ.

**Check the shape of `system`.** To mark a large shared system prompt, the field is an array of text blocks with the marker inside the block:

```json
"system": [
  {"type": "text", "text": "<large shared prompt...>", "cache_control": {"type": "ephemeral"}}
]
```

After any change, send the requests again and reread the two `usage` fields.